**When is a Managed Agents workflow out of reach, and what do I do then?**

*I maintain several Claude Managed Agents setups using dynamic workflows. In which situations should I expect not to get the workflow text, and can I still diagnose anything?*

In Claude Managed Agents (beta), the workflow comes only from asking the agent to print it. Examples of when that fails:

- no run has happened yet;
- a run is still open;
- the session is archived;
- the agent no longer has the workflow;
- the printed phase names disagree with that run's `workflow_run.created` event.

You can still diagnose from the run's events and threads, which show the phases and what each thread was first told. Label any resulting change as an inference from that evidence, since nobody read the workflow.